**Q: I flashed my M5Stack board with the m5-onboard skill and something feels off, though I can't say what. Is there a quick hardware check?**

Run `smoke_test.py`. In the m5-onboard skill, part of the cwc-makers plugin, that script checks four things on an M5Stack device: the I2C bus, the LCD, the speaker and the buttons. The skill's decision tree sends Claude to it in two situations. One is yours, a device that has been flashed and seems broken. The other is when a user wants to know what is on the bus or what the device can do. Like the skill's other scripts, it is run from inside the `onboard/` directory of the local `moremas/build-with-claude` clone.